**Break-even point for advisor `caching`? I need one number for a review checklist.**

Roughly three advisor calls per conversation. The `caching` field on the advisor tool (beta, Messages API type `advisor_20260301`) caches the transcript that the advisor model reads when the executor model consults it. At two calls or fewer, the cache write costs more than the reads save. Around three it evens out, and it improves from there. Long agent loops should have it on and short tasks should have it off.

Add a second checklist item: the value stays fixed for the whole conversation. Turning it off and on midway causes cache misses, and each toggle is an edit to `tools`, which can make the next request return a 400 error.